An explicit request from the user is the reason an email activity can be written inline without a separate gate. A second condition removes a second interruption: the person in the thread is already a HubSpot contact, so there is no contact creation to announce. Both conditions hold at the approval-gate step of the happy-path example for logging an email thread to an existing deal, which belongs to the crm-autopilot skill in Anthropic's small-business plugin.